Members of a group are shut out of a Claude Enterprise organization when the group's name in the identity provider (IdP) stops matching the name configured in Claude.ai, and they stay out until the group mappings are updated. Renaming an IdP group therefore has to be followed by a re-sync, done at Organization settings → Organization and access → User provisioning → SCIM directory sync → Sync.